Production evaluation in the commerce-evals skill (commerce-builder Claude Code plugin, anthropics/commerce-agents) consists of a judged sample of live traffic. The sample is scored against the same rubrics that the eval suite uses, a rubric being one PASS condition and one FAIL condition that goes to a judge model. What decides in production is the trend per dimension, where a dimension is something like budget respected or no invented availability.